**`null` in user preferences has two possible meanings**

`null` in `conversation_preferences` or `cowork_global_instructions` can mean that a member never set the value, or that the Claude Compliance API is withholding it. The user preferences endpoint (beta, Claude Enterprise organizations only) gives no way to tell those cases apart in its response. Absence from the default list is ambiguous in the same way. Neither a `null` nor a missing member demonstrates that the person has no saved instructions.